**Q: I switched my executor to Claude Fable 5.2 and kept Claude Fable 5 as the advisor. Now I get a 400. Why?**

The advisor tool, which is in beta, pairs the executor (the model running your request) with a second model that advises it. A Claude Fable 5.2 executor accepts exactly two advisors: Claude Fable 5.2 and Claude Mythos 5.2. Other advisors that a Claude Fable 5 executor accepts, including Claude Fable 5 and Claude Opus 5.5, return a 400 error once the executor is Claude Fable 5.2.

Change the advisor's `model` to `claude-fable-5-2` or `claude-mythos-5-2` in the same edit that changes the executor's model. A Claude Mythos 5.2 executor follows the same rule and needs one of those two models as its advisor.